Roughly half the code in a pet-adoption site's new "describe this dog" feature has nothing to do with dogs. It computes request signatures, glues a region name into a hostname, and adds a workspace header. The developer calls Claude through Claude Platform on AWS, the Anthropic-operated platform reached through an AWS account.

The Anthropic client SDK already contains a client for this platform, and it covers all three jobs. It signs requests with AWS Signature Version 4 (SigV4), constructs the base URL from the AWS region, and sends the `anthropic-workspace-id` header. In Python the client is `AnthropicAWS`:

```python
from anthropic import AnthropicAWS

client = AnthropicAWS(aws_region="us-west-2")
```

With `ANTHROPIC_AWS_WORKSPACE_ID` set in the environment, the client reads the workspace ID automatically. The SDK client for Claude Platform on AWS is in beta.